**Q: Can I pass my search API key to the helper script as a command-line argument? Something like `--key abc123`?**

You can pass arguments, but not secrets. In Claude Desktop on 3P, the `headersHelperArgs` field of a `managedMcpServers` entry is a string array. Each array item becomes one argument to the headers helper script (`headersHelper`), in order. If the field is unset, the script runs with no arguments.

```json
"headersHelperArgs": ["--profile", "search"]
```

Arguments are visible in the app log and to other processes on the device, which is why an API key must stay out of them. There are format limits too: an argument cannot be empty, and it cannot contain a double quote, a percent sign or a control character.